**Q: How do I react to audio status changes and mute someone from code in a Windows app using the Zoom Meeting SDK?**

The partner-built Zoom plugin's Windows Meeting SDK skill uses this case to illustrate its controller pattern. Write a listener class that derives from `IMeetingAudioCtrlEvent` and overrides `onUserAudioStatusChange(IList<IUserAudioStatus*>* lst)`, along with all other required methods. Register it on the audio controller with `audioCtrl->SetEvent(new MyAudioListener())`. To use the feature, call the controller's methods, for example `audioCtrl->MuteAudio(userId, true)`.

```cpp
IMeetingAudioController* audioCtrl = meetingService->GetMeetingAudioController();

class MyAudioListener : public IMeetingAudioCtrlEvent {
    void onUserAudioStatusChange(IList<IUserAudioStatus*>* lst) override {
        // React to audio events
    }
    // ... implement all required methods
};

audioCtrl->SetEvent(new MyAudioListener());
audioCtrl->MuteAudio(userId, true);  // Use feature
```